# Skills or shortcuts? Questions about repeating work in Claude in Chrome

Claude in Chrome, Anthropic's extension for the Chrome browser, offers two routes for reusing a workflow. Which route applies depends on whether you still have the classic side panel.

**I keep sending Claude the same request. How do I save it?**
Ask Claude to save it as a skill. Afterwards, typing / lets you select the skill and trigger the workflow instantly. With the classic side panel, you save a shortcut instead.

**Can I show Claude the task instead of describing it?**
In the classic side panel, yes. Start with the cursor icon in the menu bar, or type / and pick "Record workflow". Claude watches your screen and listens to your narration while you perform the task.

**What does a recording produce?**
Claude generates a shortcut with three parts: a name, a prompt that describes what you did, and the URL where the task starts.

**How do I make a reliable workflow run automatically?**
Open Claude Desktop and create a scheduled task. Give it the workflow's prompt, add a line asking Claude to use Claude in Chrome, and set the task to require your computer.

**Will that task run while my laptop is asleep?**
No. It needs the computer awake, with Claude Desktop and Chrome both open.

**How does scheduling differ in the classic side panel?**
There you can schedule the shortcut itself. Turn on the Schedule toggle while creating or editing it, then pick the frequency, the date and time, and the model. Claude runs it at that time and sends a notification when it finishes or needs input.